**`enforced_spend_limit_reached`: why the customer's cap is irrelevant**

`enforced_spend_limit_reached` arrives as a 429 from the Claude API once your organization reaches its usage tier's monthly spend cap. In Claude Platform linked billing (beta), customers have a separate spend cap for your app, but that one isn't the cause here, so raising it changes nothing. Two things clear the error: requesting a higher monthly spend cap for your organization, or the start of the next month in UTC.